**Unblocking a new hire on Agent Platform**

A platform administrator named Tomás gets a ticket from a new teammate whose Claude Code session stops with `Google Cloud authentication failed`. The rest of the team works fine on the same project.

The message means Google Cloud's Agent Platform answered with a 403, an authorization denial. Tomás has two checks to make:

1. Confirm that the required IAM roles, Google Cloud's permission grants, are assigned to the identity the teammate authenticates with.
2. Confirm that the model is enabled for the Google Cloud project, and request model access if it isn't.

Two exceptions apply. If the teammate set `CLAUDE_CODE_USE_ANTHROPIC_GOOGLE_CLOUD`, the steps for Claude Models on Google Cloud (Anthropic managed) replace these checks. If the hint inside the message says credentials are managed by this environment, the app that launched Claude Code owns the credential, and the teammate should retry or contact the administrator.